**Q: What can I type after `claude plugin marketplace add` for a GitHub repo or something on my disk?**

Claude Code reads the string and builds a marketplace source, the object that records where to fetch `marketplace.json`. The shorthand `owner/repo` produces a `github` source, and so do `owner/repo@ref` and `owner/repo#ref`, which add a ref. It must name one repository; `owner/*` is rejected.

A path to a `.json` file produces a `file` source, and a path to a directory produces a `directory` source. Both have a single `path` field. For `directory`, that's the marketplace root containing `.claude-plugin/marketplace.json`; for `file`, it's the marketplace file itself.

```bash
claude plugin marketplace add owner/repo
claude plugin marketplace add owner/repo@ref
claude plugin marketplace add owner/repo#ref
```